Imagine a company that calls Claude from an AWS account, an Azure subscription and a Google Cloud project, and that also ships a Claude-based app to outside users. It lists the AWS and Azure IDs, the Google Cloud project number and the IDs of its other Claude organizations, all from cloud admins. From Product it reports that outsiders use the app, whether they can prompt the model, a link and a brief description. Anthropic collects all this in the Verification Portal application from a vendor's link.